**The `user_ids[]` query parameter**

`user_ids[]` is an optional array of strings that filters the Claude API compliance endpoint `GET /v1/compliance/apps/chats` to chats created by specific users. One request accepts at most 10 IDs, and omitting the parameter makes the query org-wide. User IDs are enumerated with a separate call:

```http
GET /v1/compliance/organizations/{org_uuid}/users
```

The parameter is rejected alongside `order_by=updated_at`, and its use with `updated_at.*` filters is deprecated and rejected after 2026-09-22.